**Why the setup command is written first in a Helm MCP tunnel fix**

Preparing a command without running it looks odd, but it is the first step when you correct the domain or ID of a Claude Enterprise MCP tunnel on Helm with a setup-issued server certificate (Argo CD installs start a full sync instead). The reason is a warning: once the stored domain is gone, no new pod starts until the setup component has passed, so setup has to follow at once. The removal itself is a patch on the `mcp-tunnel` Secret:

```bash
kubectl -n mcp-tunnel patch secret mcp-tunnel -p '{"data":{"tunnel-domain":null}}'
```